**Q: My Claude Code desktop alert hook pops up way too often. I really just want it for permission prompts. What can I filter on?**

For the `Notification` event, the hook's matcher filters on notification type. Set `"matcher": "permission_prompt"` and the hook fires for that type alone. These are the types you can match:

- `permission_prompt`, `idle_prompt`
- `auth_success`, `auth_storage_failure`
- `elicitation_dialog`, `elicitation_url_dialog`, `elicitation_complete`, `elicitation_response`
- `agent_needs_input`, `agent_completed`
- `quota_auto_resume_fired`, `quota_auto_resume_stale`, `quota_auto_resume_disabled`
- `plugin_notification`

To cover more than one type, separate the alternatives with a pipe, as in `"permission_prompt|idle_prompt"`. A `Notification` hook that has no matcher fires on every notification Claude Code raises, which is the likely reason yours appears so often.